Vertiso Memory, a plugin in the Claude marketplace, is connected once. After that, according to its listing, an assistant can capture and recall four kinds of information: durable facts, decisions, preferences and project context. The listing says this memory carries across every tool the user uses, so the assistant does not start from scratch in each new conversation.